Midway through a long chat with a hotel's concierge bot, the spa closes for repairs, and the bot must stop suggesting it. The developer wants the new rule to count as much as the original setup instructions, and wants the cached earlier part of the chat to stay usable.

A mid-conversation system message in the Claude Messages API does both jobs. It works on supported models only. The app adds a message with `"role": "system"` right after a user turn and leaves it in that position in later requests. Its authority equals that of the top-level `system` field, and inserting it doesn't invalidate the prompt cache for the content ahead of it.

```python
messages = [
    {"role": "user", "content": "When is breakfast?"},
    {"role": "assistant", "content": "From 7 to 10."},
    {"role": "user", "content": "Any ideas for this afternoon?"},
    {"role": "system", "content": "The spa is closed. Do not suggest it."},
]
```